`tool_changes` appears on an on-demand `compaction` block (Claude API beta `compact-2026-09-04`) when the compaction request also carried the `inline-tools-2026-09-15` beta header. The field holds the net tool changes of the summarized messages, which then carry over without any re-declaration. Two conditions apply: the block goes back unmodified, and `inline-tools-2026-09-15` is sent on each request that includes it. A block lacking the field carries no tool changes, so they must be declared again in a `role: "system"` message.